The Financial Performance group in Task 4 of the initiating-coverage skill, part of the equity-research plugin in Anthropic's financial-services repository, adds five required charts to chart_03 (revenue by product) and chart_04 (revenue by geography). They are chart_02 Revenue Growth Trajectory, chart_10 Gross Margin Evolution, chart_11 EBITDA Margin Progression, chart_12 Free Cash Flow Trend and chart_14 Scenario Comparison (Bull/Base/Bear).